**Moving everyone to another model without a restart notice**

Whenever Carlos changed the models offered in Claude Desktop, he posted a message asking staff to quit the app, reopen it, and pick the new model by hand.

The managed list `inferenceModels` made most of that unnecessary. From Claude Desktop v20.12914.0 (2026-12-31), a changed list reached a running app without a restart, unless a setting that needs one changed too. Order matters as well: putting another model first replaced most users' earlier picks for new tasks and Code sessions. Projects and Code folders with a pick of their own were the exception.

Carlos moves the new model to the top of `inferenceModels` and ships that edit alone, so no restart-requiring setting travels with it. He then writes only to the owners of projects and Code folders that have their own pick.